**Rollout checklist: refusals under Resumable Messages**

Work through these checks before shipping code that lets a second model take over a turn that the first one refused.

**1. Accept beta status.** Resumable Messages is a beta feature, and its beta header is `resumption-2026-10-08`.

**2. Confirm the model is supported.** The full list, by family:

| Family | Model IDs |
| --- | --- |
| Fable | `claude-fable-5-2`, `claude-fable-5-1`, `claude-fable-5` |
| Mythos | `claude-mythos-5-2`, `claude-mythos-5-1`, `claude-mythos-5` |
| Opus | `claude-opus-5-6`, `claude-opus-5-5`, `claude-opus-5`, `claude-opus-4-8` |
| Sonnet | `claude-sonnet-5-6`, `claude-sonnet-5-5`, `claude-sonnet-5` |
| Haiku | `claude-haiku-5-5` |

**3. Confirm the platform.** Refusal handling is in beta on the Claude API, Amazon Bedrock, Claude Platform on AWS, Claude Models on Google Cloud (both Anthropic managed and Google managed) and Microsoft Foundry. Amazon Bedrock has two limits. AWS GovCloud is excluded, and on Amazon Bedrock (bedrock-runtime) the call must use InvokeModel, because Converse isn't supported.

**4. Route the right events to the right rules.** Once a request enables Resumable Messages, the feature's own refusal rules govern two situations: a `refusal` stop, and any request that uses server-side fallback. Where those rules disagree with the general rules for refusals and fallback, the Resumable Messages rules win. Audit existing refusal handlers with that order in mind.

**5. Test a refusal in the middle of a tool call.** When a request combines server-side fallback with Resumable Messages, a refusal inside a tool call can fall back. Code that expects a fallback only outside tool calls needs a case for this.